**Q: I've written plenty of injected scripts over the years. For running JavaScript on a page through the Claude Messages API browser toolset, I should finish with a `return` statement to get a value back, right?**

No, leave `return` out. The `javascript_exec` action executes the code in its `text` field in the page context and returns the value of the last expression. The instruction for it is explicit: "Write the expression you want evaluated — do NOT use `return`."

Running in the page context gives the code access to the DOM, `window` and page variables. An input whose last expression is `window.total` hands back that page variable's value:

```json
{"text": "window.total"}
```

The input type is `BrowserJavaScriptExecInput`, and it appears in a `BrowserJavaScriptExecToolUseBlock` with `name: "javascript_exec"`.